An MCP tunnel in Claude Enterprise can look healthy, pass its connection checks, and then drop as soon as direct access to Anthropic is removed by an egress policy or by the network team. One cause of this pattern is a tunnel client that is missing the address of the network's HTTP forward proxy. Without that address, the client bypasses the proxy and relies on the direct route, which the ordinary connection checks accept.